# Decision guide: choosing an Idira SWA setup for the Claude API

**Does this path fit?** It does if your workloads get their identity from Secure Workload Access (SWA), the SPIFFE implementation in Idira's Secrets Manager (Idira was previously CyberArk). SWA hands each workload a SPIFFE ID and a JWT-SVID, short for SPIFFE Verifiable Identity Document: a JSON Web Token with a brief life that contains the ID. Workload Identity Federation converts that JWT-SVID into an Anthropic access token for Claude API calls.

**Does the host type matter?** Kubernetes pods, virtual machines and bare-metal hosts all qualify, provided that the SWA Agent runs there.

**Are you ready to begin?** Confirm these prerequisites:

- An SWA trust domain has a node group that assigns the workload a SPIFFE ID.
- The workload's host runs the SWA Agent.
- The trust domain's `jwt.token_ttl` is `3600` seconds or less.
- You can create service accounts, federation issuers and federation rules in the Claude Console.

**File or code?** Choose the file when you want a separate tool to handle renewal. spiffe-helper asks the SWA Agent for a JWT-SVID, writes it out and replaces it before expiry, while the Claude SDK reads the file. Choose a token provider when your own code should fetch the JWT-SVID.

**What does the file option add to a Kubernetes pod?** It adds a sidecar container running `spiffe-helper -config helper.conf` under the workload's user, with `helper.conf` mounted in its working directory, from a ConfigMap for instance. Both containers also mount a memory-backed `emptyDir` (`medium: Memory`) at `/run/swa-agent/anthropic`, so that the token is not written to disk.